An MCP server definition with an empty or null `type` is rejected outright, with a clear error, in the Claude Agent SDK for TypeScript from version 0.3.352. An app that builds Model Context Protocol server entries in code and lets `type` end up blank or null meets this refusal when it hands those entries to `setMcpServers()`, the function that the release changed.